Architects drop links into a project assistant, and two of them fail identically: a lengthy product catalog in PDF form and a ZIP archive of drawings. The Claude API's web fetch tool returns `content_too_large` for both, for different reasons.

The catalog would push the request over the PDF page or size limits. PDFs and images already in the conversation count toward those limits, so removing some can let the fetch succeed. Setting `max_content_tokens` won't help, because that truncation limit applies to text and not to binary content such as PDFs.

The archive is neither text, HTML, nor PDF. For such content, the error can occur when the API estimates it won't fit in the remaining context window. That check doesn't apply to fetches from dynamic filtering, where Claude runs code to filter content before it reaches the context window.